**IDs that start with `mcpd_`**

An ID prefixed `mcpd_` identifies a connector's listing in the connector directory. In the Claude API's beta Connectors API, available only to Claude Enterprise organizations, this ID shows up as `directory_connector.id` on both Connector Requests and Connector Request Blocks. A caller who has read it from either kind of object can place it at the end of `/v1/organizations/connector_requests/` to fetch the member requests for that connector. In Get Connector Request, that path parameter is named `directory_connector_id`.